**`domain_claim_initiated` (Claude Compliance API)**

The `domain_claim_initiated` activity, returned by `GET /v1/compliance/activities` in the Claude Compliance API, records that a domain capture claim was initiated over personal accounts on verified domains. Its schema lists six fields: `type`, `actor`, `id`, `created_at`, `organization_id` and `organization_uuid`. It has no `domain_claim_id` field, unlike the related `domain_claim_cancelled` and `domain_claim_deadline_updated` activities, which both identify their claim that way.